**Identifying the agent behind a Managed Agents token request**

A value like `wimse://identity.anthropic.com/issuers/iss_abcdefghijklmnopqrstuv/agent/agent_011CYm1BLqPXpQRk5khsSXrs` combines a customer's `tenant` ID with an `agent_id` to name one Claude Managed Agents agent. Anthropic writes this identifier into the `sub` claim of a workload authorization grant, the signed JWT that your authorization server exchanges for an MCP access token. Identify an agent by `iss` and `sub` together, and don't authorize on `nickname`. This capability is a beta offered on request.